A copy of `shared/evals/report/build-report-lite.mjs` inside the committed eval directory is what makes an eval from `/claude-api build-eval` fully self-contained. This script is the lite builder for `report.html`, and it normally ships with the claude-api skill instead of the user's repo. It weighs 15 KB and has no dependencies, so that single file is all that needs copying.